Claude credentials never reach an application that accepts Claude accounts for login. The application learns only what the user approved. A booking site that asks for email address and name gets both along with an account identifier, while a site that requests neither gets the identifier without them. In signing in with Claude, a beta feature, these details arrive in a signed ID token.